**Q: I assumed artifacts were a paid Claude feature, since I'm on Free and never get one. Do I need to upgrade?**

No upgrade is needed. Creating artifacts in a chat works on Free, Pro, Max, Ultra, Team, and Enterprise plans, and in Claude Code on every plan that includes Claude Code. Artifacts are the designs, documents, and tools that Claude opens beside your conversation.

Check one setting first. Artifacts require **Cloud code execution and file creation** to be on; in the updated Settings layout it is named **Create and edit files**. Where you find it depends on the plan:

- Free, Pro, Max, Ultra: Settings > Capabilities
- Team, Enterprise: Organization settings > Capabilities

On your Free plan, open Settings > Capabilities and switch it on.